Clicking through consoles is discouraged at a music-licensing marketplace, where infrastructure changes go through scripts. The team runs on Claude Platform on AWS and wants to start collecting organization events without manual steps or another secret to store.

The Compliance API allows both. It can be enabled by calling Update Compliance Settings with AWS credentials. The manual alternative is for someone with the Admin role to open the Claude Console and turn on the **Compliance API** toggle on the Compliance page. On either route, the IAM principal needs the `UpdateComplianceSettings` action on `Resource: "*"`.

Setup ends there for Claude Platform on AWS: the organization creates neither a Compliance Access Key nor an Admin API key. The collector reads the Activity Feed, the organization's events, with AWS credentials, and the calling principal needs the `ListComplianceActivities` IAM action.